Which summary counts when a message list holds three of them? On the Claude Messages API, the most recent one defines the prompt's final state, and everything earlier is replaced by it. Multiple summaries can pile up in a long task or chat because the conversation may be compacted repeatedly. The one to look at is the last `compaction` block, the content block generated by threshold compaction, which is in beta under `compact-2026-01-12` and uses the `compact_20260112` edit.